**Default settings on new Claude Enterprise custom roles**

The default settings of a new custom role in a Claude Enterprise organization are permissive. For that reason, an admin who creates or modifies a role under Organization settings > Roles should confirm the settings on each tab: Capabilities, Permissions, Connectors and Models. Checking all of them avoids granting permissions that weren't intended for the role's members.